**Decision guide: which ToolUniverse setup path applies to you?**

ToolUniverse connects Claude to scientific databases, models and analysis tools. The setup path depends on your role and on where you use Claude.

**Are you working in Claude Code?** Follow the ToolUniverse guide for Claude Code. Engineers who want the technical details of the integration will find them in ToolUniverse's MCP Server Documentation.

**Are you an Organization Owner on a Team or Enterprise plan?** Your task is to make the ToolUniverse desktop extension available to the organization, after which users install it from within the Claude Desktop App. The control sits on the "Desktop" tab under Admin settings > Connectors. What you do there depends on whether your organization uses the Desktop Extension Allowlist, the setting that limits which desktop extensions users can access.

| Allowlist use | Owner's action | What users do next |
|---|---|---|
| Used | Confirm "Allowlist" is toggled on, click "Browse", search for "ToolUniverse", click it, click "Add to your team" | Download the Claude Desktop App and install the extension |
| Not used | Confirm "Allowlist" is toggled off | Install directly, since everyone in the organization can already access the Desktop Extension directory |

In both rows the final installation belongs to each team member. An owner who has clicked "Add to your team" should still instruct the team to download the app and follow the steps for individual users.

**Are you an individual user, or a member of such an organization?** Install the extension yourself in the Claude Desktop App, starting from Settings > Extensions.